Prompts sent to an Azure-hosted deployment in Microsoft Foundry won't be processed in the same location once the workload moves to Claude Opus 5.6. The warning applies when that deployment runs Claude Sonnet 5.6, 5.5 or 5, or Claude Opus 5.5, 5 or 4.8. The cause is hosting: Anthropic is the only host for Claude Opus 5.6 on Microsoft Foundry. To make the move, set up a new Claude Opus 5.6 deployment and use its name in place of the model ID in requests.